The example response of Get Tunnel, the deprecated Anthropic Admin API endpoint that retrieves one MCP tunnel by ID, shows a tunnel named "Production":

```json
{
  "id": "tnl_01Hx9Kp2RtQvMn3sWbYdLcF8",
  "archived_at": "2024-11-01T23:59:27.427722Z",
  "created_at": "2024-10-30T23:58:27.427722Z",
  "display_name": "Production",
  "domain": "a1b2c3d4.tunnel.anthropic.com",
  "type": "tunnel",
  "workspace_id": "wrkspc_01AbCdEfGhJkLmNpQrStUvWx"
}
```

Its `type` is `"tunnel"`. The endpoint, `GET /v1/organizations/tunnels/{tunnel_id}`, will be removed after a migration window in favor of `/v1/tunnels` on the Claude API.